`lockTranscriptionLanguage()` and `disableCaptions()` are the two host controls that the Zoom plugin's transcription guide shows for the Zoom Video SDK for Web. Both are awaited methods of the transcription client from `client.getLiveTranscriptionClient()`, and both take a boolean. `lockTranscriptionLanguage(true)` locks the transcription language and `false` unlocks it. `disableCaptions(true)` disables captions for everyone and `false` enables them.

```javascript
await transcriptionClient.lockTranscriptionLanguage(true);  // Lock
await transcriptionClient.lockTranscriptionLanguage(false); // Unlock

await transcriptionClient.disableCaptions(true);  // Disable
await transcriptionClient.disableCaptions(false); // Enable
```